**Q: We're planning a launch around Claude Platform OAuth. Is it stable enough to treat as final?**

Don't treat it as final. Claude Platform OAuth, the service that lets people approve your product's requests with their Claude account, is classed as a Beta Service, meaning prerelease software. Anthropic may change its endpoints, its parameters, and the way it behaves while the beta lasts, and it might not be suitable for production use.

On the contractual side, it is offered under your agreement with Anthropic (the Commercial Terms of Service, for example) together with the Service Specific Terms. Factor possible changes into your launch plan, since an integration written against today's endpoints and parameters could need updating during the beta.